**A teammate told me I can set `target` to `"prompt"` or `"model"` in an eval variant's `summary.json`. Is that right for the claude-api skill's report?**

Neither value is in the list. `summary.json` is an optional file in a variant directory (`baseline`, `v1`, ...), and its shape is:

```
{"description", "label", "target": "system_prompt"|"skill"|"tools"|"code", "suspicious"}
```

So `target` takes one of four values: `"system_prompt"`, `"skill"`, `"tools"` or `"code"`. For a prompt rewrite, the matching value is `"system_prompt"`. The other keys are `description`, `label` and `suspicious`.

You can also leave the file out entirely. When `summary.json` is missing, the report falls back to the first line of `change.md`, the file that says what changed in the variant and why.